**When nothing renews the tunnel proxy's certificate for you**

One of the three certificate options for a Claude Enterprise MCP tunnel ships without automation: setup never runs, no job renews anything, and the expiry date is yours to track. Its CA should serve the tunnel and nothing else. The reason is impersonation of your proxy, which is open to any connect token holder who can also obtain a certificate for the tunnel domain from that CA. The option with these duties is "Your own server certificate", meant for cases where the CA key must stay out of the deployment.